Carrying a project's state from one session to the next, accumulating a knowledge base over time, and referring back to earlier learnings are all possible for an agent without holding everything in its context. Anthropic attributes these abilities to a file-based feature of the Claude Developer Platform whose files sit outside the context window and persist across conversations. Introduced on September 29, 2025, that feature is the memory tool.